The `crm-autopilot` skill in Anthropic's Small Business plugin handles each HubSpot deal field differently during cleanup. `dealstage` is read-only: the skill flags discrepancies and never changes it. `amount` is flagged if a recent email or meeting implies a change, and `closedate` is flagged if it is outdated. For `hs_next_step`, the skill reads the value and proposes updates. `hubspot_owner_id` is displayed to the user and is never changed.